Installing the app on an iPhone or iPad is only the first step for an employee at an Enterprise organization that protects Claude with Microsoft Intune. The employee next signs in with organization credentials, using Microsoft, the one sign-in method available, and may need a restart. That post-install sign-in is what turns Claude for Intune, Anthropic's separate App Store app for Intune customers, into a "managed" app.